A prompt engineer keeps adding rules to her agent's instructions, yet she wants a better way to get a multi-hour build done in the right order. She looks at how riv2025-long-horizon-coding-agent-demo, Anthropic's archived re:Invent 2025 repository, approached it.

Its system prompt structures the work into phases. In Phase 2a the agent writes the AWS CDK infrastructure code and stubs. It then waits for CI/CD. In Phase 2b it writes the full handlers, and in Phase 3 it builds the frontend. Each phase has a clear deliverable that unlocks the next one.

According to the repository's onboarding guide, the agent is incentivized by phase completion, not by instructions alone. The guide names this principle "incentives over instructions" and calls it the most important design lesson in the codebase. The phase ordering is written in `prompts/system_prompt.txt`.